The `display` value for Claude's thinking governs one thing on the Claude API: how much of the reasoning a developer gets to see. Two things lie outside its reach. Billing is the first, since the full thinking is charged whichever value is chosen. The raw thinking is the second, since no `display` value returns it. The text that does appear in a thinking block is a summary of the reasoning.